# How to Get First Captions Running in the Zoom Video SDK for Web

The Zoom plugin is a partner-built Claude plugin in the GitHub repository anthropics/knowledge-work-plugins. Its video-sdk skill includes a guide to live transcription in the Zoom Video SDK for Web, and the steps below follow that guide from setup to the first line of text.

**1. Confirm the two prerequisites.** Live transcription must be enabled on your Zoom account, and the session must have the live transcription feature available.

**2. Get the transcription client.** This object carries the transcription methods. Request it from the SDK's `client` object after joining the session.

```javascript
const transcriptionClient = client.getLiveTranscriptionClient();
```

**3. Start transcription.** The guide places the awaited call inside try/catch so that a failure is caught and logged.

```javascript
try {
  await transcriptionClient.startLiveTranscription();
  console.log('Live transcription started');
} catch (error) {
  console.error('Failed to start transcription:', error);
}
```

**4. Declare the language you are speaking.** The language values come from `LiveTranscriptionLanguage`, which is imported from `@zoom/videosdk`.

```javascript
import { LiveTranscriptionLanguage } from '@zoom/videosdk';

await transcriptionClient.setSpeakingLanguage(
  LiveTranscriptionLanguage.English
);
```

**5. Listen for text.** Transcribed text is delivered by the `caption-message` event, which is registered on `client`, not on the transcription client.

```javascript
client.on('caption-message', (payload) => {
  const { msgId, text, userId, displayName, source, language, done, timestamp } = payload;
});
```

Each payload identifies the message with `msgId` and carries the transcribed words in `text`. The speaker appears as `userId` and `displayName`. The `source` field is either 'caption' or 'translation', `language` is a language code, and `timestamp` is a Unix timestamp. The `done` flag is true for a final result and false for an interim one.